Omar administers Claude Desktop for a game studio. He had set rules on what an asset-management tool could do, then repackaged the tool so it would run on the studio's SSH build host. He expects the old rules to carry over and wants nobody to switch the tool off.

Both expectations need adjusting. When an MCP server moves from `managedMcpServers` into a marketplace plugin, its `toolPolicy` doesn't move with it. To keep the same rules, Omar has to set tool permissions for the plugin server.

Setting `installationPreference` to `"required"` stops users from turning off the plugin in the Claude Desktop app. They can still turn it off in their own Claude Code settings, so `"required"` doesn't guarantee that the server is present in every Code session. Omar should review both points before removing the server from `managedMcpServers`.